A field-service app for elevator technicians follows an agent that works through repair manuals. Connections drop in basements, and after each drop the technician's transcript has holes where the agent kept working.

A new stream on a Claude Managed Agents session (beta) delivers only events emitted after it opens, so reconnecting alone cannot fill those holes. The remedy combines a fresh stream with the session's event history, in this order:

1. Open a new stream on the session.
2. List the full event history and store its event IDs in a set of seen IDs.
3. Read the live stream, skipping any event that the history list already returned.

The stream opens first so that it captures events emitted while the history is being fetched. An event can then appear in both places, and the set of IDs keeps it from being handled twice.